**Q: When I click Plug on the TRES recon gaps dashboard, the page itself doesn't change my ledger, does it? I think it only copies text.**

You have it right. In the dashboard generated by the tres-recon-gaps skill (TRES Finance plugin for Claude Code), the last column of each row holds two buttons: Plug, in blue, and Auto-fill, in purple. Clicking either one copies a ready-to-paste prompt to your clipboard and shows a toast reading "Prompt copied — paste it in the Claude chat to resolve this gap."

The HTML makes no HTTP requests and is purely a display interface. All mutations, the operations that change data, happen in Claude after you paste the prompt into the chat.